A news aggregator raises its Claude workspace's request cap five minutes before a large summarization run. The job is still held to the old rate, and an immediate listing shows the old number, so the on-call developer suspects the change was lost.

Workspace limit changes made through the Rate Limits API, part of the Admin API, take effect within about an hour. Until a change takes effect, the workspace's requests remain limited by the previous values. The aggregator should schedule the update about an hour ahead of the run.

For confirmation, read the response to the `POST` on `/v1/organizations/workspaces/{workspace_id}/rate_limits/{rate_limit_id}`. It includes the request's changes even when a list request made right afterward doesn't show them yet. This update endpoint isn't available on Claude Platform on AWS.